The Okta issuer URL identifies the authorization server that issues tokens for Workload Identity Federation with the Claude API. It follows the pattern `https://<your-domain>.okta.com/oauth2/<auth-server-id>`, where the last segment is the ID of the authorization server. For Okta's built-in default server, the path is `/oauth2/default`, which gives `https://<your-domain>.okta.com/oauth2/default` as the full URL.